Anthropic's published figures for Claude cost-optimization levers, such as prompt caching, effort and multimodel strategies, reflect list prices at the time of measurement. They will drift when models and prices change. Three properties of a workload also shift them: its escalation rate, how cleanly its tasks split, and the length of its transcripts. Developers on the Claude Platform should measure cost and quality on their own workload.